**`@modelcontextprotocol/server` and the TypeScript MCP project setup**

`@modelcontextprotocol/server` is the package that the TypeScript Model Context Protocol (MCP) server quickstart installs, together with `zod`. The dev dependencies are `@types/node` and `typescript`. Setup happens in a new directory named `weather`, initialized with `npm init -y`, and ends with an empty `src/index.ts`. The quickstart requires Node.js 24 or higher and TypeScript MCP SDK 2.0.0 or higher. On macOS or Linux the commands are:

```bash
mkdir weather
cd weather
npm init -y
npm install @modelcontextprotocol/server zod
npm install -D @types/node typescript
mkdir src
touch src/index.ts
```